`thinking.display: "updates"` is a beta value for the `display` field of Claude's `thinking` setting. It is offered on the Claude API, Claude Platform on AWS, Amazon Bedrock, Vertex AI and Microsoft Foundry for Claude Fable 5.2, Mythos 5.2, Fable 5.1, Mythos 5.1, Fable 5, Opus 5.6, Opus 5.5, Sonnet 5.6 and Sonnet 5.5 (with adaptive thinking). Requests must pass beta `thinking-display-updates-2026-08-18` in the way their platform takes beta values; otherwise `"updates"` is rejected as an unknown `display` value.